# Worked example: a `504` from Zoom Scribe fast mode

A developer builds a hosted web page where a user uploads a recording to be transcribed by Zoom AI Services Scribe. The backend uses fast mode, the synchronous single-file call:

```
POST /aiservices/scribe/transcribe
```

A user uploads an MP4 of about 59 MB and the browser shows a `504`. The developer asks Claude, which has the partner-built Zoom plugin and its `scribe` reference skill, whether the transcription failed.

**Size check.** Fast mode's formal limits are 100 MB and 2 hours, so the file is within the size limit. The skill cautions that hosted browser flows can nonetheless time out before the upstream response arrives.

**Comparison with observed timings.** The skill reported these results from a deployed sample:

| MP4 size | Completion time |
|---|---|
| ~17.2 MB | about 26 seconds |
| ~38.6 MB | about 26–37 seconds |
| ~59.2 MB | about 32–34 seconds on the backend |

At ~59.2 MB, some browser requests still appeared as a frontend `504` even though backend logs later showed `200`.

**Log check.** The developer's backend log also shows `200`. According to the skill, that pairing should be read as a timeout race at the browser or edge, and not automatically as a failed transcription.

**Fix.** For hosted UIs, the skill recommends wrapping fast mode in an async request/polling layer, so that the browser is not held open for the whole upstream response. If the app's uploads are larger or less predictable, the skill prefers batch mode, Scribe's asynchronous job interface, even for files under the formal fast-mode size limit.